No traffic flows through a newly created MCP tunnel on Claude Platform (research preview) until its tunnel stack is up inside your network and connected with the tunnel token. Creating the tunnel in the Claude Console is therefore only part of reaching your private MCP servers. Where the stack will live decides the install method: a single host can use Docker Compose, while a Kubernetes cluster gets it from the Anthropic Helm chart.